Before approving a project, an engineering manager wants a real measurement of what an agent consumes when it checks a whole team's spending through several data-heavy tools. She has only guesses so far.

A published reference point exists for Programmatic Tool Calling (PTC), the Claude API capability that lets Claude write code that calls tools inside the Code Execution environment instead of making a model round trip per tool call. In the Claude Cookbook's PTC tutorial (November 24, 2025), a Python agent on `claude-sonnet-4-6` found which engineering team members exceeded their Q3 travel budget, using a mock expense API. The complete PTC run used 15,919 total tokens and took 34.88 seconds. Traditional tool calling on the same task used 110,473 tokens and 35.38 seconds. To reproduce the example, her team needs Python 3.11 or higher, Anthropic Python SDK 0.72 or later, and an API key.